Thinking set to `between_tools` on Claude Sonnet 5.5, or to `disabled` on Claude Haiku 5.5, leads to a 400 when a system message's `output_config` sets effort, since those two models allow this only with thinking on. The other supported models are Claude Opus 5, Opus 5.5, Opus 5.6, Sonnet 5.6, Fable 5.1, Fable 5.2, Mythos 5.1 and Mythos 5.2, subject to platform limits. The feature, enabled by beta `mid-conversation-output-config-2026-07-01`, is per-message `effort`.